An OpenTelemetry span doesn't exist for every call in a Claude Managed Agents session with async tools. A call that has no event has no span either, the same as a script, which also gets none. A count of spans can therefore leave out calls that were made without an event. This rule belongs to the Managed Agents beta, which uses the `managed-agents-2026-04-01` header.